**One Haiku, four Opus: which Claude models can resume**

Only one Haiku model is on the list, `claude-haiku-5-5`. Opus has four entries: `claude-opus-5-6`, `claude-opus-5-5`, `claude-opus-5` and `claude-opus-4-8`. The three Sonnet entries are `claude-sonnet-5-6`, `claude-sonnet-5-5` and `claude-sonnet-5`. Fable contributes `claude-fable-5-2`, `claude-fable-5-1` and `claude-fable-5`, and Mythos contributes `claude-mythos-5-2`, `claude-mythos-5-1` and `claude-mythos-5`. Together these are the supported models for Resumable Messages, a Claude Platform feature in beta that continues an unfinished turn with a resumption token.